`TryPickContentBlockDelta` is the first filter applied to an event from the streaming tool runner (beta) in Claude's C# SDK. It selects content block delta events and puts the match in an `out` variable. `TryPickText`, called on that event's `Delta`, is the second filter and selects text deltas, whose content is in `Text`.

```csharp
await foreach (var stream in runner.Streaming())
{
    await foreach (var streamEvent in stream)
    {
        if (
            streamEvent.TryPickContentBlockDelta(out var deltaEvent)
            && deltaEvent.Delta.TryPickText(out var textDelta)
        )
        {
            Console.Write(textDelta.Text);
        }
    }
    Console.WriteLine();
}
```